A personal agent that handles email while drawing on web search results is reading untrusted material, so "an excellent default" lets it create draft emails and bars automatic external sending without human review. The example illustrates a wider rule: connectors stay on the corporate side of the line between corporate and production data, or, where they access untrusted sources, a human reviews every destructive or one-way decision. Where data has to cross that line, DLP or DSPM controls (data loss prevention, data security posture management) should handle it. The advice is Jason Clinton's, from Anthropic's CISO's guide to agentic AI.